# Answering Zoom's webhook URL validation challenge

To answer the challenge, a webhook endpoint returns a JSON object with two fields. `plainToken` echoes the value received in `payload.plainToken`, and `encryptedToken` is the hex HMAC-SHA256 of that same value, with the secret token (not the client secret) as the key. The SDK-free RTMS example in the Zoom plugin, part of anthropics/knowledge-work-plugins, builds this reply when the incoming event is `endpoint.url_validation`, hashing with `crypto.createHmac('sha256', SECRET_TOKEN)` into a variable `hash`:

```javascript
return res.json({ 
  plainToken: payload.plainToken, 
  encryptedToken: hash 
});
```